**I run a security team and I'm curious what Cogent's investigation stage does in practice. What goes in, and what does the agent work out?**

Cogent's platform, which uses Claude as its reasoning layer, continuously pulls data from scanners, logs, asset inventories and threat feeds, and from these it builds context about the customer's environment. Cogent's investigative agent then works autonomously on three jobs. It traces who owns each asset across systems, it combines threat intelligence and business context into a risk score, and it maps which remediation processes apply to each asset. When an issue warrants deeper analysis, your team can ask questions in plain language and receive clear, explainable findings, according to the Cogent case study on claude.com.